**Do tool approvals in Claude Managed Agents need a different event for MCP tools than for bash? And can I see afterward how a call was judged?**

One event covers them all. When a permission policy requires confirmation, you send `user.tool_confirmation` to approve or deny the call, whether it targets a prebuilt agent tool, an MCP server tool, or one of your custom tools.

To see how a call was evaluated in Claude Managed Agents (beta), read the tool-call event itself. Both `agent.tool_use` (prebuilt tools such as bash) and `agent.mcp_tool_use` (MCP server tools) carry `evaluated_permission`. They usually carry an `evaluation` field too, but not always, so treat that one as optional. In the Java and PHP SDKs the first field is `evaluatedPermission`; in C# and Go the two are `EvaluatedPermission` and `Evaluation`.